**Q: Where do I find the Claude Tag stuff in Anthropic's Rust SDK? I looked under `client.messages()` and got nowhere.**

Claude Tag resources are organization-level and in beta, so the Anthropic Rust SDK (anthropic-sdk-rust) puts them behind `client.beta().organization().claude_tag()`. From there you pick a resource such as `slack_workspaces()` or `bundles()`, and every call goes to an endpoint under `/v1/organizations/claude_tag/`. Each method takes its own params struct, and awaiting the call gives you that method's return type. Creating a bundle, for example, takes `BundleCreateParams` and yields `BetaClaudeTagBundle`:

```rust
// params: BundleCreateParams
client.beta().organization().claude_tag().bundles().create(params).await
```